A bare `Anthropic()` client, constructed with no credential arguments, works once you have run `ant auth login`, the browser sign-in of the Anthropic CLI. The login stores an OAuth profile on disk, and later `ant` commands and Claude API SDK calls find it automatically. The benefit stops at code that goes through `ant` or an SDK. A script that reads `ANTHROPIC_API_KEY` directly from the environment does not pick up the profile.